# Reference card: availability and data status of the Claude tool search tool

The tool search tool is a server-side tool that lets Claude discover tools from a catalog and load them on demand instead of reading every definition up front. It works with every model through the Messages API.

**By API**

| API | Tool search |
| --- | --- |
| Messages API | Available |
| Message Batches API | Can be included in requests |
| Managed Agents | Not available |

**By platform**

| Platform | Condition |
| --- | --- |
| Claude API | Available |
| Claude Platform on AWS | Available |
| Amazon Bedrock | Available |
| Amazon Bedrock (`bedrock-runtime`) | InvokeModel API, not the Converse API |
| Claude Models on Google Cloud (Anthropic managed) | Available |
| Claude Models on Google Cloud (Google managed) | Available |
| Microsoft Foundry | Available |

**By data arrangement**, for `/v1/messages` with the `tool_search` tool

| Arrangement | Status |
| --- | --- |
| Zero data retention | Eligible, with restrictions for Covered Models |
| HIPAA | Not eligible |

Three entries deserve a second look. An integration on `bedrock-runtime` that is built on Converse has to send its tool search requests through InvokeModel instead. Managed Agents is excluded even though every model supports the tool, so model support alone does not settle whether the feature can be used. The two data arrangements have opposite answers, and eligibility for zero data retention does not extend to HIPAA.

As for how the data is handled, Anthropic runs the tool on its side, searches the tool definitions in the request in memory for each call, and stores nothing once the response has been returned.